**What are the analytics cookies on Anthropic's sites actually for? Does anything depend on them?**

Anthropic does not need Analytics cookies in order to deliver its Services. Their job is to enhance how the Services perform. Examples of what they do include analyzing website traffic or performance and helping Anthropic understand how you interact with its website or Services. That sets them apart from Necessary cookies, which supply basic functionality such as authentication and cannot be refused. If you want a say over how and when your personal data is shared or used, enabling global privacy controls in your browser is one available route.